**FAQ: will Claude Code read my AGENTS.md once, twice, or not at all?**

Claude Code v2.1.277 or later can load `AGENTS.md`, the instruction file shared among coding agents, without help. These answers cover setups built before that.

**My `CLAUDE.md` has an `@AGENTS.md` import. Must I remove it?**
No, it can stay. Delete the `CLAUDE.md` if the import is its only content, or hold on to it when some of your sessions can't load `AGENTS.md` directly.

**Does that import duplicate content if I have Claude read both files?**
It doesn't. Setting **Project instructions** in `/config` to `claude-md-and-agents-md` loads each directory's `CLAUDE.md` files and then its `AGENTS.md`, but Claude Code skips any `AGENTS.md` it has already loaded through an import or a symlink.

**My `CLAUDE.md` is a symlink to `AGENTS.md`. What now?**
Do nothing, or delete the link. Claude reads the content a single time whichever you choose.

**Which setup does produce two copies?**
A `SessionStart` hook that prints `AGENTS.md`. Once Claude reads the file directly, the hook's output adds a second copy to the context, so remove the hook.

**Which setup might produce no copy?**
A `CLAUDE.md` that asks Claude in ordinary words to go read `AGENTS.md`. The content reaches Claude only if it chooses to open the file. You have two fixes: delete that `CLAUDE.md` so the direct loading takes over, or swap the sentence for an import.

```markdown
@AGENTS.md
```